A warehouse's pallet-labeling agent slowed down last Tuesday, and the developer hopes that the server saved timing data somewhere that she can dig out after the fact.

Unless telemetry was already on, no such data exists. The self-hosted Claude Managed Agents server records no traces or metrics until you turn them on with the standard OpenTelemetry environment variables, and it sends them only where those variables point. A Prometheus endpoint can also expose metrics.

To be ready for the next slowdown, she sets those variables to point at her collector, then decides how much history to keep. That decision isn't made on the server, which keeps no log files and stores no traces or metrics. Her log pipeline, collector, and tracing backend determine how long the log, traces, and metrics are kept, so a month of look-back has to be configured in those systems.